A campaign cannot be called good or bad without knowing what it was for, so when a merchant's operator has given no goal, Claude is instructed to ask first. Where a goal has been stated, the spend, revenue, return and status are judged against it, and those four values come from a `get_campaign_performance` fetch made in the same conversation. This is how the `marketing-campaigns` skill in the anthropics/commerce-agents repository directs the merchant agent to source and read campaign results.